`retrieve_advanced` is the Python hybrid search function in the Claude Cookbook guide "Enhancing RAG with contextual retrieval" (September 13, 2024). It merges semantic (embedding) search from a `ContextualVectorDB` with BM25 keyword search from an `ElasticsearchBM25` index. Two optional arguments set the balance: `semantic_weight` defaults to 0.8 and `bm25_weight` to 0.2, and both can be tuned for the use case.

```python
def retrieve_advanced(
    query: str,
    db: ContextualVectorDB,
    es_bm25: ElasticsearchBM25,
    k: int,
    semantic_weight: float = 0.8,
    bm25_weight: float = 0.2,
):
```